**Q: I always assumed "human in the loop" just meant somebody who approves the AI's answer at the end. Is that how the Claude Academy student course uses the phrase?**

The meaning is broader than a final sign-off. In Claude Academy's AI Fluency for Students course, "the human in the loop" is the decision-maker who steers AI interactions with judgment, creativity and ethics. Steering includes deciding what to ask in the first place, not only checking the result. The course also says that being the human in the loop means maintaining decision-making control in all AI interactions, so the role is not reserved for selected tasks. Lesson 5 of the course, "Being the human in the loop," is devoted to this idea.